Who may use an AI system, and what data may they reach through it? An organization settles both questions with permissions assigned by role, matched to each person's job responsibilities and to how sensitive the information is. Anthropic's Enterprise AI Transformation Guide refers to this part of an AI governance framework as access controls and counts it among the framework's critical components.